**The volume graph in the claude-tag-oncall plugin**

The claude-tag-oncall plugin supplies oncall skills for @Claude Tag, and its charts reference, `references/charts.md`, fixes the shapes of the figures that incident work keeps needing. One of them is the volume graph, a plot over time of a single metric: the one that the incident moved. It is the figure for questions such as "how big is the incident", "did the fix help" and "is traffic back to normal".

The metric is drawn as a rate and never as a raw cumulative count. Claude is told to use events/sec, or a per-bin figure with the bin-to-day conversion stated once in the caption. For counts, the y-axis starts from 0.

Two kinds of labelled line go on top of the series. Vertical lines mark the incident window, one at onset and one at each mitigation or deploy. A further line shows the threshold in the metric's own unit, where the threshold is either the monitor's or the target that the team holds the signal to.

Finally, the graph needs a comparator, meaning something to read the metric against. The reference allows two. The first is the same weekday of a pre-incident reference week, overlaid as a dashed grey line. The second is a counterfactual band, which shows "what it would have been", and is used where one can be computed. When a band cannot be measured, it receives a conservative floor and an "at least" label. The reference forbids the alternative, which it calls "a point estimate dressed as a measurement".